Rosa runs operations for a small logistics firm, and a few weeks ago she set Claude up to write her a morning briefing on her laptop. Now she wants to check on it and can't remember where its controls live.

Her briefing is a local scheduled task in Claude Code Desktop, meaning recurring work that runs on her own machine. Each such task has a detail page. To reach it, Rosa opens the **Code** tab, clicks **Scheduled** in the sidebar, and clicks the task in the list. If her app still shows the feature under its earlier name, the sidebar entry reads **Routines** instead.

Once on the detail page, she can run the briefing right away, pause or resume it, edit it, look through its past runs, review the tool permissions it has been allowed, or delete it.